A swing trader follows a dozen Jakarta stocks and a couple of indices through the trading day. He wants to check whether Claude has tools for charts and within-the-day figures, and whether any batch versions exist. The tool list for the Invezgo connector in the Claude marketplace shows both. Its chart and intraday tools include `chart`, `chart-indicator`, `index-chart`, `intraday`, `intraday-data` and `intraday-index`. Three more carry a batch prefix: `batch-intraday-data`, `batch-intraday-index` and `batch-order-book`. These sit alongside the listing's description of real-time and historical price charts, intraday data, order book and technical indicator charts for the Indonesia Stock Exchange. He asks Claude in English or Bahasa Indonesia, and all of the tools are read-only. Using them takes an OAuth sign-in and an Invezgo account with an active ADVANCE, PRIME, MAX or ELITE plan.